**Orchestrator-subagent compared with agent teams**

Two of the multi-agent patterns that Anthropic describes place one agent over several workers. They differ in worker persistence.

*Structure.* Hierarchy defines orchestrator-subagent. A lead agent plans the work, may handle some subtasks itself while dispatching others to subagents, and synthesizes the returned results into a final output. In agent teams, a coordinator spawns workers, called teammates, as independent processes. They claim tasks from a shared queue, work autonomously across multiple steps, and signal completion.

*Lifespan.* A subagent is spawned for one bounded subtask and terminates after returning its result. Teammates stay alive across many assignments, and the coordinator doesn't reset them between tasks, so they accumulate context and domain specialization that improve their performance over time.

*Fit.* Anthropic recommends orchestrator-subagent when decomposition is clear and subtasks have minimal interdependence. Its example is automated code review, where security vulnerabilities, test coverage, code style and architectural consistency each go to a specialized subagent. Agent teams are recommended when subtasks are independent and benefit from sustained, multi-step work. The example there is a migration of a large codebase between frameworks, with each service assigned to a teammate and the coordinator running integration tests across the full system.

*Information flow.* An orchestrator can mediate between subagents and route information. Teammates can't easily share intermediate findings, which makes independence the critical requirement for agent teams: if one teammate's work affects another's, neither is aware and their outputs may conflict. Detecting completion is harder too, since the coordinator must handle partial completion when one teammate finishes in two minutes and another takes twenty.